**Which team gets which action? An assignment guide for administrators**

An organization on Claude Platform on AWS rarely gives all administrative IAM actions (prefix `aws-external-anthropic`) to one role. Start from the job and grant what it calls.

**The job is managing workspaces.** Grant `CreateWorkspace` (`POST /v1/organizations/workspaces`), `ListWorkspaces` (`GET /v1/organizations/workspaces`) and `UpdateWorkspace` (`POST /v1/organizations/workspaces/{id}`). CloudTrail classifies them as Management events, its category for control-plane operations.

**The job is writing user profiles.** Grant `CreateUserProfile` (`POST /v1/user_profiles`), `UpdateUserProfile` (`POST /v1/user_profiles/{id}`) and `CreateUserProfileEnrollmentUrl` (`POST /v1/user_profiles/{id}/enrollment_url`), as needed. These are Data events.

**The job is deciding where telemetry goes.** `CreateAccountTelemetryDestination` (`POST /v1/organizations/telemetry_destinations`) and `UpdateAccountTelemetryDestination` (`POST /v1/organizations/telemetry_destinations/{id}`) are account-scoped and need `Resource: "*"`. One destination can export telemetry from every workspace in the organization, in every region, so reserve both for principals trusted with all of it.

**The job is only attaching a workspace to a destination.** `AddTelemetryDestinationWorkspace` authorizes `POST /v1/organizations/telemetry_destinations/{id}/workspaces/{workspace_id}`. It applies to the workspace in the route, and only when the destination's **Workspaces** option is **Selected**.

**The job is registering external keys or publishing skill versions.** A `Create*` grant covers neither. `POST /v1/organizations/external_keys` needs `RegisterKey`, and `POST /v1/skills/{id}/versions` needs `UpdateSkill`.

**The job involves the compliance routes.** Reading `GET /v1/compliance/activities` takes `ListComplianceActivities`. Answering a review case through `POST /v1/compliance/review/cases/{id}/respond` takes `RespondToAccountComplianceReviewCase`. Both are Management events.